**Can my agent run a library's test suite across several Python versions in one Managed Agents cloud sandbox, and is uv there?**

Yes to both. A cloud sandbox in Claude Managed Agents (beta) has four Python versions installed: 3.10, 3.11, 3.12 and 3.13. The default is 3.11, which is what the `python3` command runs. Each of the others has its own command:

```bash
python3 script.py       # Python 3.11, the default
python3.12 script.py    # Python 3.12
```

For package management the sandbox offers pip, uv and Poetry.

One thing affects a multi-version run: the common pre-installed libraries, such as NumPy and pandas, are set up only for the default `python3` interpreter. This list describes `cloud` environments; a self-hosted sandbox has whichever Python your worker provides.